**Long skill lists on Bedrock, Vertex and Foundry**

Skill lists in Claude Code include a description for each skill. On Bedrock, Vertex and Foundry, Claude Code 2.1.359 (January 5, 2027) changed how a long list is handled: descriptions are shortened so that they fit. Before that release, descriptions in a long list were dropped on those three platforms.